**Q: Claude Code Desktop turned off for the org. Is that logged? Event name?**

Yes, the Claude Compliance API activity feed logs it. When Claude Code Desktop is disabled for an organization, the feed at `GET /v1/compliance/activities` records an activity of type `org_claude_code_desktop_disabled`. When it is enabled, the type is `org_claude_code_desktop_enabled`.

Either record includes an `actor`, and either may include `current_value` and `previous_value`, which are optional fields holding a boolean or null. Put one or both type names in the `activity_types[]` query parameter to narrow the results. That parameter cannot be combined with `exclude_activity_types[]`. A page may hold fewer than `limit` activities while `has_more` is `true`, so keep paging until `has_more` is `false`.